**Troubleshooting: credential problems in Claude Code self-hosted sessions**

Applies to Claude Code self-hosted environments (public beta; Team and Enterprise plans), where your own runners execute cloud sessions.

**The wrapper script or a lifecycle hook can't reach the cloud metadata endpoint.**
This is expected once the endpoint is blocked, because both share the session's container. Keep the block in place, whether it is IMDSv2 with a hop limit of one, GKE Workload Identity with metadata concealment, or an explicit deny for `169.254.169.254` in the container's network namespace. Moving it to a subnet-level egress policy won't work, as those policies don't intercept link-local metadata traffic. Instead, exchange the session JWT at your own token service over allowlisted egress, or adopt a file-based web identity such as IRSA (IAM Roles for Service Accounts) on Amazon EKS. Behind a self-hosted Agent Proxy, only a runner that registers directly supports the JWT exchange.

**The token minted in the wrapper script doesn't help the first clone.**
The initial clone precedes the wrapper. Handle it in a `checkout` lifecycle hook, or set `--use-anthropic-git-proxy` when all of the session's repositories are on github.com. Don't solve it by baking a long-lived SSH key or broad personal access token into the image. The wrapper remains the place for per-session push and API tokens.

**Claude reaches GitHub directly although Anthropic-managed git is in use.**
Check whether the session can read one of the host's own GitHub credentials, and remove it from the session's reach. Look for a personal access token, a token saved by `gh auth login`, or `GH_TOKEN` in the runner's environment. Any readable GitHub credential is usable by Claude at its full access. A tightly scoped clone credential in the image is an allowance for deployments without Anthropic-managed git.